Lars is adding a log line to an admin dashboard at a shipping company on Claude Enterprise. After an install rule is deleted, his code reads an `id` field from the reply and prints an empty value every time.

The Remove Plugin Installation Setting endpoint of the Claude Plugins API returns a `DeletedPluginInstallationSetting` object, a confirmation that names the Plugin and the target in place of an ID. A successful 200 response looks like this:

```json
{
  "plugin_id": "plugin_01JyHfbRkZvD1gW7oTqXc3Ne",
  "target": {
    "type": "organization"
  },
  "type": "plugin_installation_setting_deleted"
}
```

The `type` field is always `plugin_installation_setting_deleted`. `plugin_id` is the Plugin's ID. `target` is a `PluginInstallationTarget` object that says whose setting was removed, which here is the organization-wide one. Lars should log `plugin_id` and `target` together to identify what was deleted.